The reason `organization_binding_mismatch` concerns who sent a thinking block, where other reasons concern edited history or a change of model. The Claude Messages API reports it in `input_transformations` (beta header `thinking-binding-controls-2026-08-01`) when another account sends a block that comes from one of these models:

- Claude Fable 5.2
- Claude Mythos 5.2
- Opus 5.6
- Sonnet 5.5+
- Claude Haiku 5.5

As with any drop, a block removed for this reason is not billed.